The clinical-trial-protocol skill in Anthropic's healthcare plugin applies seven quality checks to its research step for all interventions, whether device, drug or biologic. At least 3-5 similar trials must be identified. Study designs must be appropriate for the intervention type, primary endpoint recommendations must be clear, and sample size considerations must be provided. The FDA guidance has to be relevant to the intervention or indication, the duration recommendations realistic, and the population criteria specific enough.